The tool search tool in the Claude API finds tools through their names, descriptions, argument names and argument descriptions, so wording affects discovery. Write names and descriptions that are clear and descriptive, with keywords matching how users describe tasks. Prefix names consistently by service or resource, for example `github_` or `slack_`, so one search matches the whole group. Monitor which tools Claude discovers and refine the descriptions accordingly.